**Rewind and the Up key in the VS Code new look**

Rewinding a session and pressing the Up key both changed in the new look of the Claude Code panel for VS Code, in version 2.1.339 (December 7, 2026). A rewind was changed to continue in the same tab, with the later messages placed in an archived copy. The Up key was changed to keep your draft, where it had been replacing the draft with an earlier prompt.